A Claude Code project, the ongoing conversation in which Claude starts a thread for each task and runs the threads in parallel, uses your plan faster than a single session does. This applies to the Projects public beta on Pro, Max, Ultra, Team, and Enterprise plans. For one task that fits in a session, starting a cloud session yourself is the recommended route.